**Which eval cases will break when I lower Claude's effort? I'd like to list them and special-case them.**

No stable list exists to build that on. Lowering the effort level on the Claude API does not make a fixed set of cases fail. The failures move between runs, because shallower thinking fails wherever the margin is thin, that is, on whichever cases were close calls to begin with.

In practice, a case that fails in one low-effort run may pass in the next while a different case fails in its place. Special-casing the failures from a single run targets a set that can change when you rerun. If you are cutting effort to reduce cost, read the eval's overall results across several runs instead of the identity of the failing cases.